# Design note: which HTTP and URL attributes to build on in Anthropic SDK spans

**Context.** A team exports OpenTelemetry spans from the Anthropic SDK. It wants to sample some endpoints less often than others and to group the kept spans by destination.

**Sampling.** The sampler keys on `http.request.method` and `http.route`. The SDK sets both when it starts an `anthropic.<resources>.<method>` span (the `CLIENT` span of methods such as `anthropic.models.list` or `anthropic.files.upload`), which lets an OpenTelemetry sampler use them.

**Grouping by destination.** Dashboards group on `server.address`, which every SDK request span has. It is the host of the client's base URL, and that is `api.anthropic.com` by default. On a cloud platform's client, it is that platform's host instead.

**Why not `url.full`.** This attribute is assembled from five parts:

1. `url.scheme`
2. `server.address`
3. the port, when the base URL has one
4. `url.path`
5. `url.query`

It is useful for reading a single span, but it can be missing. In metadata-only mode, `url.full` is absent whenever that mode leaves out `url.query`.

**Why not `url.query`.** It isn't a raw copy of the query string, because it keeps only the query parameters that the endpoint defines. It is absent in two situations: the request has no such parameters, or the mode is metadata-only and the query has a sensitive parameter, such as `email`.

**Consequence for queries.** A missing `url.query` doesn't prove that the request had no query. In metadata-only mode, a span for a request with an `email` parameter lacks both `url.query` and `url.full`, so any panel that uses them treats them as optional.